# Code review: a project `.claude/settings.json` for Claude Code

The pull request adds this file:

```json
{
  "model": "claude-sonnet-4-6",
  "language": "frenhc",
  "maxEffortLevel": "medium",
  "modelSettings": {
    "claude-sonnet-4-6": {
      "maxEffortLevel": "max"
    }
  }
}
```

**On `language`: please fix.** The value should be `"french"`. Nothing warned you about it because Claude Code never validates this key. It forwards the string verbatim to Claude as the instruction for which language to answer in, so the misspelling arrives exactly as typed.

**On `model`: fine, with a caveat.** New sessions will start on Sonnet 4.6, and people can still change models mid-session. If our admin has set an organization default model to override user selection, that model replaces this choice, as it would for a user or local file.

**On the effort caps: correct, but narrower than the description claims.** The top-level `maxEffortLevel` (Claude Code v2.1.267 or later) holds models to `medium` reasoning effort, and the `modelSettings` entry with `"max"` exempts Sonnet 4.6. The description calls Sonnet 4.6 "uncapped everywhere", which overstates it. A per-model entry replaces the top-level key only inside the settings source that defines both, here this project file. Caps from user, local or managed settings continue to bind Sonnet 4.6, and the lowest cap across scopes is the one that applies. An effort limit that the organization sets for the model is compared the same way, with the lower cap winning.

**On placement.** If the aim is to enforce the cap across the organization, deploy it in managed settings.